**Q: After rolling self-hosted Claude Managed Agents back to 0.16.x on Docker Compose, will upgrading again bring `/workspace` files back, or do I have to put them there by hand?**

The upgrade brings them back for sessions that weren't archived, deleted, or lost in a database restore. Releases 0.16.x and earlier don't mount session volumes, so the files are missing from `/workspace` while the volumes stay on disk. When you upgrade, the files return as they were before the rollback.

That state doesn't include work done on the old release, where new files last only until the sandbox stops. Sessions that were archived, deleted, or lost in a restore are treated differently: the upgrade deletes their volumes, even with idle cleanup (timed deletion of idle sessions' files) off. Copy those volumes first.